**First project with the Anthropic SDK. If I hit the Claude fast mode limit and haven't written any error handling, does my script crash on the spot?**

Not on the first `429`. Fast mode, enabled with `speed: "fast"`, has its own rate limit, and exceeding it returns a `429` error with a `retry-after` header saying when capacity is available. The SDK reacts by itself: it waits for that delay and sends the request again, up to two times by default. In Python, `max_retries` changes the count.

The wait is typically short, since fast mode rate limits replenish tokens continuously, and requests succeed once capacity is available. The retries are finite, though, so a Python script should still be ready for `anthropic.RateLimitError` if the limit is still exceeded after the last one.